Priya runs engineering at a logistics firm that has just signed up for Claude through Google Cloud. Her developers keep asking her where to find the Anthropic API key for Claude Code, and her finance lead wants to know which vendor will send the invoice.

Neither question needs a new account. When a company buys Claude through Google Cloud, Claude Code and Claude Desktop reach Claude through that company's own Google Cloud project. Each developer signs in with Google Cloud credentials, so there is no Anthropic API key to hand out. The usage is billed by Google Cloud.

Priya can tell her team to stop looking for a key. What they need is the Google Cloud project, permission to call Claude in it, and a Google Cloud sign-in. Finance should expect the charges from Google Cloud.